**Sending a follow-up without interrupting Claude in Claude Code**

You can line up your next instruction while Claude is still busy in Claude Code. Write it and press `Enter`. The turn in progress carries on, and your entry appears in a list in the conversation until it goes out. A shell command prefixed with `!` can wait in line this way, as can most commands, though some, such as `/status`, run immediately when sent. Claude Code calls these waiting entries queued messages.